`ops` is a tool category (a named group of pre-built tools) offered to every breakout of Anthropic's Python Agent SDK workshop, `anthropics/agent-sdk-workshop`. It provides five tools: `get_service_status`, `query_metrics`, `get_recent_alerts`, `search_runbooks` and `read_runbook`. Its data comes from `services.json`, `alerts.json` and `runbooks.json`. The category is useful for SRE and incident response agents and is set in `config.py`.

```python
TOOL_CATEGORIES = ["ops"]
```